**Q: I just created a memory on Amazon Bedrock with plenty of text, but the response says `"content": null`. Did my text get lost?**

A `null` there reflects the response view, not a loss of text. The Claude API's beta Create a Memory endpoint on Amazon Bedrock has an optional `view` query parameter that determines whether the returned memory includes its `content`. On create operations `view` defaults to `basic`, and a `basic` response sets `content` to `null`.

To get the text back in the create response, request the `full` view:

```
POST /anthropic/v1/memory_stores/{memory_store_id}/memories?view=full
```

Even under the `basic` default, the response carries `content_size_bytes` and `content_sha256`, which are always set. Retrieve operations default to `full`, so fetching the memory by its ID also returns the content.